GCC High, DoD and 21Vianet tenants register their own Entra app for the Claude Office add-in in a national portal, because apps don't replicate across Microsoft national clouds. US Gov tenants use `portal.azure.us` and 21Vianet tenants use `portal.azure.cn`. The manifest gains `graph_cloud=us-gov-high`, `us-gov-dod` or `china`. According to the claude-for-msft-365-install plugin, the redirect URIs `brk-multihub://pivot.claude.ai` and `https://pivot.claude.ai/msal-redirect.html` stay unchanged, since the add-in is served from the same domain in every cloud.